**My RAG search prints a score beside each chunk, so I've been picking the highest one as the best match. Correct?**

Not if the score is a cosine distance; in that case it's the reverse. A lower distance means higher similarity, so the chunk with the smallest value is the most relevant to the query.

The retrieval-augmented generation (RAG) example in Claude Academy's "Building with the Claude API" course reports cosine distances. For the question "What did the software engineering dept do last year?", "Section 2: Software Engineering" of the sample report scored 0.71 and the Methodology section scored 0.72. Section 2 has the lower distance, which makes it the closest match, with Methodology second.